# Timeline: five prompt caching findings from August to October 2026

Prompt caching on the Claude API stores a prompt prefix so that later requests read it at a cache-read price, which differs by model. Entries last 5 minutes or 1 hour. Anthropic measured the feature several times in 2026.

**August 19.** A 20-issue triage job ran on Claude Sonnet 5 three times with caching off and three times with it on, with `max_tokens` at 700 and no thinking option set. The average session cost $3.36 USD uncached and $0.57 USD cached, which was 83% less.

**The 14 days ending August 23.** Aggregated first-party usage (direct API product only, Anthropic-internal organizations left out) showed that the median agent-loop organization-day, meaning one organization's qualifying traffic on one day, read 84.2% of its input tokens from cache. The upper quartile read 91.7%, and about 72% of coding organization-days reached 80% or more.

**List prices as of October 12.** Three recorded Claude Sonnet 5.5 triage sessions were re-priced and showed an 86% saving (86% to 87% across the sessions). The rise over Claude Sonnet 5 came from a lower cache-read price: at the launch price of $0.20 USD per million tokens, the saving was 82%.

**October 21, lengthening the duration.** On Claude Fable 5.1, Claude Opus 5.5, Claude Sonnet 5.5 and Claude Haiku 5.5, a conversation cached at 5 minutes received a 1-hour request that added a turn. That request read nothing and rewrote the full prompt at the 1-hour price in 55 of 55 trials. The following 1-hour request read everything in 36 of 36.

**October 21, shortening the duration.** On the same four models, a 5-minute request sent to a conversation cached at 1 hour read all of it and wrote only the new turn, 12 times out of 12.